The operations lead at a trading desk wants all network costs from a busy wallet collapsed into one line. He plans to narrow the rule to gas entries as an extra precaution.

That extra filter would lose data from the rollup. In TRES Finance, a rollup rule consolidates repetitive sub-transactions per day or month, and its `fees` field takes three values:

- `INCLUDE` selects transactions plus their fees.
- `EXCLUDE` selects transactions without fees.
- `ONLY` selects only the fee sub-transactions, both GAS and FEE.

The tres-rollup-rules skill in the TRES Finance plugin for Claude Code says that a gas/fee rollup uses `fees: ONLY` by itself. `ONLY` already covers both kinds of fee, so adding `subtxType: GAS` is redundant and wrongly drops the FEE sub-transactions. His rule should set `fees: ONLY` and leave `subtxType` unset.